**My requests all come back successful with top-level `cache_control` set, so caching is definitely happening, correct?**

A successful response proves nothing about caching on the Claude API. Automatic prompt caching aims its breakpoint (the cutoff for what gets cached) at the last cacheable block. If the final block of the prompt isn't an eligible target, the system steps backward to the closest block that is, without telling you. When the search turns up no eligible block at all, the request runs uncached and no error is raised.

The response's `usage` object is where you find out. `cache_creation_input_tokens` counts tokens written to the cache on that request, and `cache_read_input_tokens` counts tokens served from it. Send the same request twice and confirm that the second one shows `cache_read_input_tokens` above zero.